**`apiKey`, `authToken`, `credentials`, `config` and `profile`**

These five options of the Anthropic TypeScript SDK client (`@anthropic-ai/sdk`) are mutually exclusive. The repository's CLAUDE.md states that the client rejects more than one of them with a `TypeError`. A client built with just one, such as `apiKey`, does not trigger this rejection:

```js
import Anthropic from '@anthropic-ai/sdk';

const client = new Anthropic({
  apiKey: process.env['ANTHROPIC_API_KEY'],
});
```

Adding `authToken`, `credentials`, `config` or `profile` to that same options object would cause the rejection.